Liam reused the address that works for his team's laptops, `http://collector.example.com:4317`, when he set up monitoring for Claude Code cloud sessions in an Anthropic-hosted environment. The collector's domain is on the environment's allowlist, but no data arrives. He considers trying port 4318 next.

Neither port will get through. Claude Code sends its OpenTelemetry export through the cloud session's network, and that network blocks ports such as 4317 and 4318. The collector, meaning the server that receives the exported metrics and events, must be served at an `https://` endpoint on port 443.

Liam exposes his collector over HTTPS on port 443 and sets `OTEL_EXPORTER_OTLP_ENDPOINT` to that address, for example `https://collector.example.com:443`. He makes the change where his other `OTEL_*` variables for those sessions live, either the `env` block of server-managed settings or the cloud environment's environment variables.